**README for `agents/`: rules for editing a synced definition**

Files in this folder describe our Claude Managed Agents agents. On each merge, a CI script pushes them with `agents.update()` (`POST /v1/agents/{id}`).

**The script sends no `version`.** It owns these agents, which is the situation where leaving the field off fits. Its updates apply unconditionally and never hit a version conflict. The price is silence: when another update runs concurrently with the script's, the most recent one replaces the other and no error reaches either caller. Change these agents by editing the files, not by calling the API by hand.

**Spell out the `model` object.** The script includes `model` on every push, and a supplied object replaces the stored one's fields, with `effort` as the sole exception. A complete entry looks like this:

```json
{
  "model": {
    "id": "claude-opus-5-6",
    "effort": "high",
    "inference_geo": "us"
  }
}
```

- `inference_geo` pins the geography that serves the agent's model requests. If a file's `model` object loses that line, the next push clears the pin. Keep the line in place for as long as the pin should hold.
- `effort` sets the effort level. Deleting the line while `id` stays `claude-opus-5-6` does not reset anything, because the stored `high` is retained and the file no longer shows it.
- A pull request that changes `id` and omits `effort` moves the agent to the new model's default level. Reviewers should check that a model swap states the intended level, or says in its description that the default is wanted.